**Converting a cURL script to `ant`: what happens to the beta header?**

*My shell script handles files on our self-hosted Claude Managed Agents server. I'd like to swap cURL for the `ant` CLI and don't know how the header translates.*

In cURL, the files beta travels in a header:

```
anthropic-beta: self-hosted-files-2026-12-09
```

With `ant`, you supply the same value as a flag: `--beta self-hosted-files-2026-12-09`. Session commands need more than that, so on those also pass `--beta managed-agents-2026-04-01`.

Whichever tool you use, your server returns a `400` error when a request uploads, lists, reads, downloads, or uses a file without the files beta. Send it only to the self-hosted server, where the Files API is in preview, because the hosted service refuses it.